How does a server that runs `ant`, the Anthropic CLI, satisfy a Workload Identity Federation rule that asks for a workspace ID? Exporting the ID on its own won't do it, because `ant` without a profile does not forward `ANTHROPIC_WORKSPACE_ID` to the exchange. Two settings solve the problem together. One is a federation profile (a named configuration that `ant` reads) whose `workspace_id` key holds the workspace ID. The other is the environment variable `ANTHROPIC_PROFILE`, set to that profile's name.